A help desk technician is writing an onboarding note for colleagues. Some of them let Claude work in their own Chrome or Edge tabs, and others use the browser inside the desktop app. He wants to explain whether the addresses Claude visits get screened, and whether the two groups are screened against different lists.

The feature to describe is the site safety check in Claude Desktop on third-party (3P). Both routes use one list, Anthropic's site safety list. Claude in Chrome, Anthropic's extension for Google Chrome and Microsoft Edge, checks website addresses against it. The built-in browser checks public website addresses against the same list. His note should also say who can use which: on 3P, Claude in Chrome is available only to organizations managed from the Enterprise Admin Console, and organizations configured through MDM, a local file, or a bootstrap server use the built-in browser.